**Q: We sign in to the Claude apps gateway with Google Workspace. Which claim name do I use to pick up Google groups from the token?**

There isn't one, because Google's id_token carries no groups claim. Use the `google_groups` block under `oidc` in `gateway.yaml` instead. With it, the Claude apps gateway looks up the signed-in user's groups through the Google Workspace Admin SDK Directory API, using a service account (`service_account_json_path`) that impersonates a Workspace administrator (`admin_email`).

The email addresses of a user's groups become that user's groups claim. As a result, `allowed_groups` (who may sign in) and `managed.policies.match.groups` (which managed policy applies) match on group emails, so write those addresses in your rules:

```yaml
oidc:
  allowed_groups: [developers@example.com]
```